Compaction, in its server-side form on the Claude API, condenses the earlier parts of a conversation into a summary. It does so automatically and on the server, which lets the conversation carry on past the context window limit (the cap on the text a model can reference, including its own response). Use it when conversations regularly come close to that limit. The feature is in beta and is available for Claude 4.6 and later models and for Claude Mythos Preview.